Backing up summary tables, having records available for regulatory inspection and spotting patterns in individual participants all require unsummarized data. Appendix listings serve these purposes, ordered first by treatment group, next by subject ID and last by visit or date. They hold demographics, every adverse event, concomitant medications, lab values with their CTCAE (adverse event severity) grade, efficacy endpoint values and protocol deviations, while serious events, events leading to discontinuation and deaths (with narratives) are listed separately. The Step 4 reference of the clinical-trial-protocol skill in Anthropic's anthropics/healthcare repository sets this out as Section 9.4.8.